A security engineer has built a checklist from the rules written for her type of product and considers it finished. A colleague asks whether a baseline exists that covers every approved offering, whatever its type.

It does. Under the Anthropic Cyber Defender Program Requirements (version 1.0, effective November 16, 2026), every Program Offering, whether a Managed Service or a Constrained Offering, must meet two further sets of rules. The first is the "Cyber Verification Program Security Requirements" set out in the Cyber Verification Program Addendum. The ones that apply are those for the access tier at which the company makes the Program Model available in the offering, and the Offering Approval states that tier. The second is any additional written security requirements that Anthropic provides in connection with any other Program Model. She adds both to the checklist alongside the type-specific rules.